**Q: I was about to save some notes as `SKILL.md` in the OpenShell quickstart folder for Claude Managed Agents, but I have a feeling that filename breaks `ant apply`. Am I right?**

You are. A file named `skill.md` or `SKILL.md` must never be added to that directory, `managed-agents/self-hosted-sandboxes/openshell` in anthropics/claude-quickstarts. The `ant apply` command walks the directory it is given, and with such a file present, `ant apply .` would take the whole directory for one skill resource. It would then stop finding the agent, defined in `./agents/openshell-demo.md`, and the environment, defined in `./environments/self-hosted.yaml`, which are the two resources that the NVIDIA OpenShell quickstart uses `ant apply` to create. Both the lowercase and uppercase spellings are ruled out.